**I want to read my `study-plan.yaml` from the claude-for-legal Law Student plugin by hand. How are phases, subjects and sessions structured, and do I fill in the history myself?**

In the study-plan skill's template, each phase has a `name`, `start`, `end` and `focus`. Each subject has a `priority`, `weekly_hours` and a `methods` list. Each scheduled date lists sessions with `subject`, `method` and `duration_min`, plus `n_questions` for MBE sessions:

```yaml
subjects:
  evidence:
    priority: high  # weak
    weekly_hours: 5
    methods: [mbe, flashcards, essay]
schedule:
  - date: 2026-05-08
    day: Thursday
    sessions:
      - subject: Evidence
        method: mbe
        duration_min: 60
        n_questions: 25
session_history: []
```

The history is written by other skills. `session_history` starts empty, and the bar-prep, flashcards, drill and irac skills append to it as sessions complete.